Moving tool execution onto your own servers leaves long-lived agent memory where it was: Anthropic hosts each memory store and its version history. What your side receives is temporary. While a self-hosted Claude Managed Agents worker (beta) is serving a session with an attached store, it keeps local files in the sandbox and sends changes back to the hosted store. Those local files sit under `/mnt/memory/`.